The crossword-clue generator for a puzzle magazine is supposed to sign in to the Claude API with no secrets in its code. Its developer set two variables, a rule ID and a token path, yet the Anthropic SDK never attempts the keyless sign-in.

One variable is missing. The SDK performs the Workload Identity Federation token exchange from the environment with no constructor arguments, but this direct path activates only when three things are all set:

```bash
export ANTHROPIC_FEDERATION_RULE_ID="fdrl_..."
export ANTHROPIC_ORGANIZATION_ID="<organization UUID>"
export ANTHROPIC_IDENTITY_TOKEN_FILE="/var/run/secrets/anthropic.com/token"
```

The organization UUID appears on the Organization page in the Claude Console. `ANTHROPIC_IDENTITY_TOKEN`, the literal JWT, can stand in for the file variable. The SDK also reads `ANTHROPIC_WORKSPACE_ID`, but the path activates with or without it; that variable is required when the rule covers all workspaces or more than one.